At an airport shuttle operator, the person who runs the company PKI proposes a plan: register the root authority with Claude Platform, then let a subordinate authority sign the certificate for the machine that fronts the MCP servers.

The plan doesn't meet the rules for MCP tunnels on Claude Platform (research preview). The server certificate, which the MCP tunnel proxy presents during inner TLS, has to be signed directly by a CA registered on the tunnel, with no intermediates. Whichever CA signs it is the one to upload with `POST /v1/tunnels/{tunnel_id}/certificates`, and that CA must meet the tunnel's CA requirements.

She also checks her issuing template for `ExtendedKeyUsage`. The extension is optional, but when it is present it must include `serverAuth`. These requirements apply only to certificates from one's own PKI, since the setup component's certificates already comply.